**A 400 response when updating Claude Tag settings for a Slack conversation**

An HTTP 400 comes back whenever the target of a Claude Tag settings change is a Slack group direct message. The reason is the conversation type: group direct messages accept no settings at all, so there is nothing to change. Callers meet this behavior in the Claude API's beta Update Slack Channel endpoint, whose route is `POST /v1/organizations/claude_tag/slack_channels/{id}`.